**Q: I'm new to this. What does the corporate-legal plugin keep track of for me, and where do my setup answers end up?**

According to the orientation message in its cold-start-interview skill, Anthropic's corporate-legal plugin maintains a practice profile holding your materiality thresholds, consent style and board format. It also maintains per-deal folders with diligence grids, closing checklists, disclosure schedules and a compliance calendar. The setup interview learns which areas of corporate work are live for you and how you run them, then writes that into a plain-text file. The plugin's skills read that file every time. Your answers are not locked in: the message says "Everything you answer can be changed later."